**Add plugins** is the button for bringing in plugins and skills when the **Organization settings** of a Claude Team or Enterprise organization has a **Plugins** page. **Upload a file** accepts a plugin zip or a skill file. **Create a plugin** is for one you write in the browser. **Sync from GitHub** and **Sync from GitLab** use a plugin marketplace repository containing your plugins. **Browse Anthropic sources** offers one of Anthropic's catalogs. In this layout, **Add marketplace** is on the **Marketplaces** page, where you use it to add another marketplace.